**Database schema and report template: which part of an Agent Skill do they belong in?**

Bundle them as resources. In an Agent Skill, resources are reference materials such as database schemas, API documentation, templates or examples, and they are the content type meant for factual lookup. A column name or a template layout is something Claude should look up, so it fits here better than in the workflow guidance of `SKILL.md`.

Save each one as its own file in the Skill directory and reference it from the instructions. A resource loads into Claude's context only when Claude reads it. If a request needs the schema and not the template, the template stays on the filesystem and uses no tokens.